Rare slow requests are hard to measure from a short run. If a test of a Claude application covers only a few dozen tasks, any figure for the slowest 1 in 100 requests should be read as a hint. A dependable number takes many tasks. That figure is the p99 latency, which the `/claude-api latency-optimize` workflow labels "Slowest, p99".